For elicitation in the Model Context Protocol (MCP), three finalized Standards Track Specification Enhancement Proposals (SEPs) address separate needs. Secure out-of-band interactions through URL mode elicitation are the subject of SEP-1036 (created 2025-07-22). Defaults for every primitive type in an elicitation schema come under SEP-1034 (also 2025-07-22). Better, standards-compliant enum schemas for elicitation are handled by SEP-1330 (2025-08-11). Each carries the status Final.